After switching off one of its agent's tools, a genealogy research site sees a refusal in a new session with no hint of which rule caused it. The developer combs through the permission settings looking for a rule that denies calls and finds nothing.

No rule was consulted. In Claude Managed Agents (beta), a permission policy governs when an enabled tool runs. If the agent names a tool that is not enabled in the session, the server denies the call without evaluating any policy. The tool-use event then carries `evaluated_permission: "deny"` and omits the `evaluation` object, which normally names the policy behind an outcome.

For the site's log viewer, a `"deny"` with no `evaluation` can be labeled "tool not enabled," separate from denials by the `auto` policy, whose `evaluation.type` is `"auto"`. Sessions with async tools have their own rules for which calls to a tool that is not enabled have an event.